Status updates and logs in MCP

An operation that runs for a long time can report how it is going, and in the Model Context Protocol (MCP) the message type for those updates is the Progress Notification. System log messages travel in a different type, the Logging Message Notification. Neither one asks the receiver to answer, because MCP notifications are one-way, in contrast to request-result messages that come in pairs.